**Q: I was about to write a second palette for dark mode in my MCP App, plus my own reds and greens for status. Is that work necessary in Claude?**

Not for anything you style with the host's color tokens. These are CSS custom properties that an MCP App automatically receives from the host client, and all of them adapt to light and dark mode automatically. They cover backgrounds, text, and borders, and there is a set of ring tokens as well. Status is handled by semantic accent colors, with `info`, `danger`, `success`, and `warning` variants. For example, `color-text-success` is `#265B19` in light mode and `#7AB948` in dark mode, and `var(--color-text-success)` resolves to the right one. Your own brand colors are fine for accents and identity, but the core UI should use the provided palette.